**The held-verdict notice in Claude Code's sec-default mod**

A mod is a Claude Code plugin whose behaviour lives in a hooks module. The built-in `sec-default` mod keeps an organization's permission rules out of reach of the plugins a person installs, which sit in the user tier. When it holds a verdict over such a plugin on the `tool.check` event, it tells the person in the transcript and the debug log, once for each name and kind in a session:

```
The deny rule in your settings (<rule>) stands over <plugin>'s answer on this <tool> call (allowModsToOverrideDenyRules)
```

The wording does not depend on how the plugin changed the verdict. A looser answer produces this line, and so does the same decision under other words or another rule.

Eight kinds can be named: `deny rule`, `ask rule`, `<event> hook's ask`, `<key> setting's ask`, `<plugin>'s ask`, `ask cap`, `permission prompt` and `refusal`. A `permission prompt` is an ask that names nothing, and a `refusal` is a deny that names no rule. The words `in your settings` and the rule itself appear only for the two rule kinds. Where the engine ran several plugins as one batch, the notice names them together the way the engine does, as in `audit+easy`.

A plain `-p` run writes the notice to the debug log alone. The call is nonetheless denied, or asked about, with its own message.

The notice is sent past the user tier, as the mod's `ui.log` row specifies. The reason is nesting: a person's hook that heard the line would be running inside sec-default's own `tool.check` hook, and the engine leaves a hook out of whatever is raised from inside it.